A freelance developer is prototyping a video kiosk for a museum. Every file compiles, but the last step of the build, where the pieces are joined into a program, stops with this message:

```
error LNK2019: unresolved external symbol "CreateZoomVideoSDKObj"
```

The Build Errors Guide in the Zoom plugin, found in Anthropic's knowledge-work-plugins repository, gives the cause for the Zoom Video SDK for Windows: the SDK library is not linked. Two Visual Studio settings fix it, one telling the linker where to look and the other naming the library.

First, she adds this to Additional Library Directories (Linker → General):

```
$(SolutionDir)SDK\lib
```

Second, she adds this to Additional Dependencies (Linker → Input):

```
sdk.lib
```